**Annotated listing: one conversation turn in a Managed Agents session, in order**

The Ruby script below runs a single turn on Claude Managed Agents. It assumes a `client`, an existing `agent` whose toolset uses the `auto` permission policy, and an existing `environment`. The `approve` method is yours to write.

```ruby
# (1)
session = client.beta.sessions.create(
  agent: {type: "agent", id: agent.id, version: agent.version},
  environment_id: environment.id,
  async_tools: {type: "enabled"},
  title: "Quickstart session"
)

# (2)
stream = client.beta.sessions.events.stream_events(session.id)

# (3)
client.beta.sessions.events.send_(
  session.id,
  events: [{
    type: "user.message",
    content: [{type: "text", text: "Review the auth module"}]
  }]
)

# (4)
stream.each do |event|
  case event.type
  in :"agent.message"
    event.content.each { |block| print block.text }
  in :"agent.tool_use" | :"agent.mcp_tool_use"
    if event.evaluated_permission == :ask
      client.beta.sessions.events.send_(
        session.id,
        events: [{
          type: "user.tool_confirmation",
          tool_use_id: event.id,
          result: approve(event) ? "allow" : "deny"
        }]
      )
    end
  in :"session.status_idle"
    break unless event.stop_reason.type == :requires_action
  in :"session.status_terminated"
    break
  else
    # ignore other event types
  end
end
```

**(1)** The session names the agent by type, ID and version, and the environment by ID. Every later call identifies the session through `session.id`.

**(2)** The stream opens ahead of the message. It delivers only the events that occur after it opens, so anything that happens earlier never arrives on it. This ordering is called stream-first.

**(3)** What the user says travels as a `user.message` event containing text content. The method is `send_`, with an underscore that keeps it clear of `Kernel#send`.

**(4)** Under `permission_policy: {type: "auto"}`, a tool call may stop and wait for your decision, and this loop supplies it. Have `approve` ask a person or apply a rule of your own. If the run has no one watching it, the result should be `deny`. An `approve` that returns true for everything sends `allow` to each paused call, which should never be done.